**Checking my understanding: with Areta in Claude I can search my own memories plus ones other people have shared with me, and I get some way to verify what comes back?**

Yes on both counts. Areta, the Claude marketplace plugin that turns conversations captured with a wearable into memories, lets you search two sets: your own memories and those explicitly shared with you. The word "explicitly" in its listing matters, since the search it describes reaches another person's memories when they have been shared with you in that way. For verification, the listing says searches come with supporting transcript excerpts, which you can read to check the details.